"Who actually puts the files on disk?" asks the operations lead at a wind-farm maintenance company. The agent's saved turbine notes simply appeared in the sandbox while it ran in Anthropic's cloud, and she wants to know what changes now that it will run on company hardware.

Those notes live in memory stores, part of Claude Managed Agents (beta on the Claude API). Attaching a store to a session works the same way in both kinds of environment. What differs is who materializes the store, meaning who turns it into files in the sandbox. In a cloud environment, Anthropic's infrastructure does that job. In a self-hosted environment, her own worker, the process that claims sessions and runs them on her machines, downloads each store into the sandbox and syncs the agent's changes back. Her team therefore has to run a worker able to mount memory stores and prepare its host.